Artifacts is where a Claude Design design is saved. A prototype, mockup or set of screens that Claude builds from a conversation is stored there, and Artifacts can be opened from the Claude sidebar. Saving the design does not expose it to anyone else: other people can't open it until the person who created it shares it.